**Decision Guide: Placement, Attributes and Size for a Zoom iframe**

Three choices shape an embedded Zoom Meeting SDK or Video SDK page. The options here are those in the Web SDK Embedding guide of the Zoom plugin, a partner-built Claude plugin in Anthropic's knowledge-work-plugins repository.

**Where does the SDK run?** It can be loaded in the main page (same-origin), in an iframe on the same domain (same-origin iframe), or in an iframe on a different domain (cross-origin iframe). The next two choices concern the iframe options.

**Which attributes does the iframe carry?** The guide shows two sets.

| Attribute | Minimal configuration | Basic embedding example |
|---|---|---|
| `allow` | `camera; microphone; display-capture` | `camera; microphone; display-capture; autoplay; clipboard-write` |
| `sandbox` | `allow-scripts allow-same-origin allow-forms` | `allow-scripts allow-same-origin allow-forms allow-popups` |

The basic example extends the minimal one with `autoplay` and `clipboard-write` in `allow`, and with `allow-popups` in `sandbox`.

**How is the frame sized?** The basic example has a fixed height, using `style="width: 100%; height: 600px; border: none;"`. The mobile-responsive version wraps the iframe in a centered container no wider than 1280px. It gives the frame 100% width and 100vh height, capped at 720px. At screen widths up to 768px, it subtracts 60px from the height to account for mobile browser chrome:

```html
<style>
  .zoom-container {
    position: relative;
    width: 100%;
    max-width: 1280px;
    margin: 0 auto;
  }

  .zoom-container iframe {
    width: 100%;
    height: 100vh;
    max-height: 720px;
    border: none;
  }

  @media (max-width: 768px) {
    .zoom-container iframe {
      height: calc(100vh - 60px);
    }
  }
</style>
```